Deciding when to split off work is something Claude's latest models, such as Claude 4.6 and later, do on their own initiative. Given a job with parts that suit a specialist, the model notices the opportunity and passes those parts along without having been told to. What it depends on is having delegation tools present, each one clearly described in its tool definition. Anthropic calls this behavior subagent orchestration, where a subagent is a specialized agent that receives delegated work, and recommends letting Claude orchestrate naturally while monitoring for overuse.